To fetch bootstrap settings without each user signing in, an organization running Claude Desktop on a third-party (3P) deployment leaves `bootstrapOidc` unset and supplies request headers, which the app then accepts as enough authentication for the fetch. Those headers come from the static object `bootstrapHeaders` or from the executable named in `bootstrapHeadersHelper`. One precedence rule matters when both mechanisms are active: should a per-user sign-in also take place, the `Authorization` header carries the sign-in's token and not the value that the helper script printed.